**Q: Invoices & Payments for GoHighLevel: which connector does it ship with, and what host does it reach?**

The connector is named Makebox Ghl, and it connects to `mcp.makebox.ai`. It appears first under "What's included" on the plugin's listing in the Claude plugin marketplace, ahead of the eight skills that also come with the plugin, such as `send-invoice` and `check-unpaid-invoices`. Makebox Ghl is the only connector that the listing shows for Invoices & Payments for GoHighLevel, and `mcp.makebox.ai` is the only address given for it.